**How is the revenue-by-product chart drawn in initiating-coverage Task 4?**

With matplotlib's `stackplot`, which layers each product's revenue on top of the previous one as a filled area. The example from Task 4 (Chart Generation) of the initiating-coverage skill in Anthropic's anthropics/financial-services repository uses a 10x6 figure and four sample product series:

```python
fig, ax = plt.subplots(figsize=(10, 6))
ax.stackplot(years, product_a, product_b, product_c, product_d,
             labels=['Product A', 'Product B', 'Product C', 'Product D'],
             colors=['#1f77b4', '#ff7f0e', '#2ca02c', '#d62728'],
             alpha=0.8)
```

The x-axis is labeled "Year" and the y-axis "Revenue ($M)". The title reads "Figure 3 - Revenue by Product/Segment (2020-2029E)", and the image is written to `chart_03_revenue_by_product_stacked_area.png`.